Who judges whether a diligence finding is material, who chooses the response, and who sends the brief? Materiality was already settled at extraction time and is simply reported. The response to a finding is left open, with the decision surfaced rather than made. Sending falls to a human, because the skill's role stops at the draft. These are the stated limits of deal-team-summary, the briefing skill in the corporate-legal plugin of Anthropic's claude-for-legal repository.